**Error: `Bedrock streaming response has content-type`**

An error beginning `Bedrock streaming response has content-type` means Claude Code rejected an Amazon Bedrock streaming response because a gateway rewrote its `Content-Type` header. The message names the value received and mentions the `CLAUDE_CODE_DISABLE_BEDROCK_CONTENT_TYPE_GUARD` variable. The common rewrite is `text/event-stream`, produced by an integration that re-emits the stream as server-sent events. To fix it, have the gateway forward the body and the original `application/vnd.amazon.eventstream` header unmodified.